A commerce agent, as defined in Anthropic's "A guide to the anatomy of effective commerce agents," is an agent that simplifies buying and selling across an online catalog. The guide describes two kinds. Consumer-facing agents search, compare, substitute and assemble the order, which could be a retail cart, a travel itinerary, a mobile plan change, or seats held for a show. Business-facing agents answer questions about sales, run promotions and campaigns, and manage inventory and pricing.